A predictable schedule for Model Context Protocol specification releases comes from a proposal that was opened on 2026-09-17 and reached Accepted status on 2026-10-14. Its author, Kurtis Van Gent, was also its sponsor, acting for the MCP Core Maintainers. The proposal is of the Process type and is tracked as PR #3398. Its name is SEP-3398, "Release Cycle Updates."